**Two identical IDs after deleting a Code Artifact**

The deleted Artifact's ID shows up twice in the body that the Claude Compliance API returns from Delete Code Artifact (`DELETE /v1/compliance/apps/code/artifacts/{artifact_id}`), and the two values always match. For example, `cart_xyz789` appears under both names. The field to read is `code_artifact_id`. The duplicate, `id`, is deprecated in favor of it.